A marketing strategist belongs to his agency's Claude Team organization, to a second organization he works with, and has an individual plan on the same account. After he misplaced his tablet, the agency's administrator ended his sessions. He then found himself logged out of the second organization and his individual plan too, and assumed something had broken.

Nothing had. The administrator used "Sign out everywhere," a beta action on Claude Team and Enterprise plans. Sessions and trusted devices are tied to the person's account, not to a single organization, so the action also signs the member out of every other organization or individual plan they use.

He can simply sign in again. An administrator about to choose this option from the three-dot menu in Organization settings > Members can tell the member beforehand how far the sign-out reaches.